**Managed `enabledPlugins` in Claude Code**

`enabledPlugins`, when set in managed settings, installs or enables Claude Code plugins across a fleet of machines without each user asking for them. It is a tool for an admin. The owner of a plugin marketplace has no equivalent inside the catalog: entries in `marketplace.json` have no field that installs a plugin. Through the catalog, users install a plugin themselves with a command such as:

```
/plugin install code-formatter@your-marketplace
```